A developer working in a terminal who wants to move to the Claude desktop app can launch it from the Claude Code command line, pointed either at the folder they are in or at a session. For a session, they add `--continue` or `--resume <id>`. Claude Code 2.1.285 (September 29, 2026) introduced the flag that does this, `--desktop`:

```
claude --desktop --resume <id>
```